**I figured only the customer can undo a Linked billing link, and that I'd get an alert when they do. Am I wrong on either count?**

On both. With Linked billing, in beta as part of Claude Platform OAuth, the connection between a customer's Claude organization and their user profile usually ends in one of three ways. The customer can unlink your app, an Admin of your own organization can unlink the customer in the Claude Console, or your back end can end the connection through the API. Some less common endings exist as well. As for alerts, Anthropic doesn't tell you when a customer unlinks, so checking whether each customer is still linked is your job.